**I opened platform.claude.com/playground and can't find my evals. Am I looking in the wrong menu?**

*I used to keep test cases and templated prompts in the Claude Console Workbench.*

You aren't missing a menu. The July 17, 2026 notice about sunsetting the legacy Workbench warned that the updated Workbench, at platform.claude.com/playground, did not support three things from the old one: saved prompts, variables, and evals.

That notice told users to export whatever data they wanted to keep, and it named two places to do so: the banner, and **Organizational Settings**. It also set August 17, 2026 as the day access to the legacy Workbench would end. On August 18, 2026, the Workbench was renamed playground.